**Design note: a schema and a prompt for reading stock trades from an image**

Structured output parsing means getting typed fields from an image instead of a paragraph. The Claude Cookbook notebook "Multi-modal" (March 2024, Python) does this for a sample image named `ark_email_sample.png`. It pairs LlamaIndex's `AnthropicMultiModal` class, which sends images and text to Claude, with `MultiModalLLMCompletionProgram`, LlamaIndex's multi-modal Pydantic program. The import is `from llama_index.core.program import MultiModalLLMCompletionProgram`.

**The schema has two levels.** Both classes extend Pydantic's `BaseModel`, and one nests inside the other.

```python
from pydantic import BaseModel

class TickerInfo(BaseModel):
    """List of ticker info."""
    direction: str
    ticker: str
    company: str
    shares_traded: int
    percent_of_total_etf: float

class TickerList(BaseModel):
    """List of stock tickers."""
    fund: str
    tickers: list[TickerInfo]
```

`TickerInfo` describes one entry with three strings, an integer share count and a floating-point percentage. `TickerList` is the outer object, holding a fund name and a list of those entries.

**The prompt matches that shape.**

```python
prompt_template_str = """\
Can you get the stock information in the image \
and return the answer? Pick just one fund.
Make sure the answer is a JSON format corresponding to a Pydantic schema. The Pydantic schema is given below.
"""
```

The instruction to pick just one fund lines up with `fund: str`, a field that holds a single name. The two closing sentences request JSON and point to the Pydantic schema. The template itself lists none of the fields, since the notebook hands `TickerList` to the program separately through the `output_cls` argument of `MultiModalLLMCompletionProgram.from_defaults`.